**Last month someone disabled the KMS key behind our Claude workspaces and our on-call tooling never fired. Does Claude Platform have something that calls us when that happens?**

Register an organization webhook endpoint. That is a URL of yours where Anthropic sends events about your organization, and a customer-managed encryption key that stops working is one of the things it can report. Your server can then turn the event into an alert in your own tooling.

The feature is in beta on the Claude API, and its beta header is:

```
anthropic-beta: webhooks-2026-10-07
```

Your organization needs the feature turned on. One that can use customer-managed encryption keys has it, unless HIPAA readiness is enabled, which rules it out. You manage endpoints with the Admin API under `/v1/organizations/webhooks`.